Issue-tracking data gives a Claude Code productivity report a view of the work itself: how many issues were created and completed, how many development issues remain in progress, the completion ratio, the average age of an issue, and which tickets are active at each priority level. Claude Code obtains this through the Linear MCP integration. An example using sample tickets (KAS-10 through KAS-15) appears under the heading Linear Integration Metrics in the sample Claude Code Productivity Report in Anthropic's `claude-code-monitoring-guide` repository.